The Cyber Verification Program (CVP) is accepting constrained product applications, Anthropic announced in the Claude changelog. Through these applications, an organization can ask for approval to offer certain types of cyber products built on Claude. A constrained product is one that customers use for defensive security work without directing the model or seeing its raw output. CVP accepts the applications for Defense Access, and products of this type come with a data retention requirement.